Creating an interactive Dash data app, deploying it, and managing it are three jobs that one Claude marketplace listing says Claude can handle without the user leaving the chat. The claim covers management as well as creation and deployment, and it applies to apps made with Plotly Dash. The listing that makes this claim belongs to the plugin named Plotly Cloud.